**Worked example: from a Q3 spreadsheet to a Q4 budget model in Claude**

A marketer runs three campaigns across social, search and email and keeps the Q3 impressions, clicks, conversions and spend in an XLSX file. She drags the file into Claude's chat box area. Browsing for it through the (+) button in the chat bar would also have worked.

Claude needs business context to make helpful recommendations, so her prompt includes four statements:

- The target ROI is 300%+.
- The industry benchmark is 200-250% ROI.
- Enterprise customers have 3x higher LTV (lifetime value) than SMB customers.
- Up to 30% of the budget can be shifted based on performance.

A marketer who lacks a benchmark figure can use Claude's Research feature to find one. Research differs from a simple search in that Claude goes deep across online sources and every connected tool. It runs for a few minutes and returns a thorough report whose citations can be checked.

In Claude Academy's version of this example, the Excel performance dashboard that Claude built had three components. The Budget Optimization Model listed reallocation recommendations with their projected impact. The Channel Analysis broke performance down by channel and added cross-channel attribution insights. The Campaign Overview reported ROI, CPA and conversion rate for each campaign, and its conditional formatting marked the top and bottom performers.